# A developer's first Claude Code launch under server-managed settings

Server-managed settings are the configuration that a Claude for Teams or Claude for Enterprise Owner publishes for Claude Code. The client fetches them from Anthropic's servers at startup and polls hourly while a session is active. A client signed in through a Claude apps gateway behaves differently: it gets its settings from the gateway and waits for them before the session starts, so the sequence below doesn't describe it. On a saved Team or Enterprise claude.ai login, Anthropic also usually requires the settings before a session starts, and that requirement takes precedence over this sequence.

**Sign-in.** The machine has no cached settings. When the developer signs in at startup, as on a first run or after `/logout`, Claude Code holds the session for up to five seconds to let the fetch finish.

**The settings arrive in time.** If they need no security approval, their allow, ask and deny rules are in force as soon as the session opens. Two managed values don't get that guarantee. The session doesn't use the `model` setting, and it can begin in a mode other than `permissions.defaultMode`. Settings that do need security approval apply once the developer approves them.

**The fetch is still running.** The developer might begin working before the settings load, during which time the restrictions aren't yet in effect.

**The fetch fails.** A session that does start has no server-managed settings. Endpoint-managed settings, meaning those deployed to the device through MDM or a managed settings file, continue to apply. Interactive sessions and Claude Desktop's Code tab show a warning that no remote policy applies. If an endpoint-managed source sets `forceRemoteSettingsRefresh`, Claude Code exits.